An administrator who wants to see which role-based access control groups a Claude Enterprise tenant contains can ask the Claude API for the list. The operation is named List RBAC Groups, uses the HTTP method GET, and lives at the path `/v1/organizations/rbac_groups`. It sits among the beta organization endpoints. Before building on it, check the organization type, because the RBAC Groups API is offered to Claude Enterprise organizations and to no others.